**The "When to invoke" heading in an agent body**

"When to invoke" is a heading in the Markdown body of a Claude Code plugin agent. The plugin-dev agent-development skill uses it for the agent's detailed trigger scenarios, written as two to four prose bullets. Each bullet begins with a scenario name in bold and then says what the situation looks like and what the agent should do.

```markdown
## When to invoke

- **[Scenario name].** [What the situation looks like and what the agent should do.]
- **[Scenario name].** [Same.]
```